Going from a raw open dataset to an explorable figure can happen in one conversation with Claude. You attach the file and request a two-line description of its contents, then ask for three ideas for showing the data. After choosing one, you tell Claude to build that idea by its number, compare the result with the data, and have problems fixed. A final request adds interactivity. This sequence is lesson 33 of Claude Academy's beta course AI Fluency for Scientists.